**So the single agent loop kit is basically Anthropic saying one agent always beats many, and it strips out all my subagents?**

No. Anthropic's single agent loop kit states plainly that it does not assume a single loop always wins. Its approach is to measure. Each change is scored on the same eval, a set of test tasks for the system, both before and after the change is made. A subagent, one of the specialist agents behind the router or orchestrator, goes away only when the numbers show that its replacement holds. Subagents that earn their own context are kept, and the main agent calls them as tools.